Five hours a week, no marketing staff, and a year-end campaign that still has to be planned: this is the situation of the operations lead in a nonprofit marketing example from Claude Academy. The tool she works with is Claude Cowork, and her case is told in the tutorial "Plan a year-end campaign with Claude".